The Activity Feed and the content endpoints are two parts of Anthropic's Compliance API with different reach. The feed surfaces administrative and resource events across the whole organization. The content endpoints are narrower: they serve only Claude Enterprise data. That group consists of the endpoints for chats, files, projects, and project attachments, along with those for local session transcripts (sessions on users' machines) and remote session transcripts (sessions in the cloud).